A grants administrator at a research institute is asked whether a federally supported study has to plan for surprises that raise the risk to volunteers, and what such a surprise usually sets in motion.

According to section 8.4.1 of the clinical protocol template in the clinical-trial-protocol skill, found in Anthropic's anthropics/healthcare repository, reporting of unanticipated problems (UPs) applies to non-exempt human subjects research conducted or supported by HHS, the Department of Health and Human Services. The protocol provides the definition of a UP being used for that trial. An incident, experience or outcome that meets the definition generally will warrant consideration of changes to the protocol or consent, in order to protect the safety, welfare or rights of participants or others. Other UPs may warrant corrective actions at a specific study site. The administrator first checks whether the study is non-exempt and conducted or supported by HHS.